`/miro-doc` is the custom skill in the Miro plugin for Claude Code that writes documents on the Miro canvas. Its companion `/miro-table` builds structured tables. The two belong to a set of six skills included with the plugin, which connects Claude Code directly to a user's Miro boards.